A developer at a small publishing house is building a tool that answers editors' questions about manuscripts. The answers read well, but the editors keep asking the same thing: "Where in the manuscript does it say that?" She has been pasting passages into the chat by hand and comparing them with each answer.

The Claude API has a feature for this called citations. With citations, Claude references specific parts of the source documents that the developer provides in the request, and the application can show users exactly where each piece of information in an answer comes from. Instead of hunting through the manuscript, an editor sees which passage backs each statement. She turns the feature on by adding a `title` and `"citations": {"enabled": True}` (Python) to the document block that carries the manuscript.